Enterprise Frontier Safeguards (EFS), Anthropic's beta Zero Data Retention (ZDR) offering, supports Claude Managed Agents only partly. Sessions can run in some workspaces that use EFS. Those sessions aren't eligible for ZDR, because Anthropic stores each session's data, including its prompts and responses, and EFS doesn't cover that data.